**Which beta header do Claude Managed Agents sessions use, and can I move the same code between clouds?**

The header is `managed-agents-2026-04-01`. Sessions, the resource that runs an agent inside an environment, have beta status on each of the four supported platforms:

- Claude API
- Amazon Bedrock
- Claude Platform on AWS
- Claude Models on Google Cloud (Anthropic managed)

Portability has one flagged exception. On Amazon Bedrock, most of the standard session samples need changes and some parts of the usual session guidance don't apply, so read the separate Claude Managed Agents for Amazon Bedrock guide before porting anything there. Keep in mind that Amazon Bedrock and Claude Platform on AWS are listed as two different platforms, and the warning about samples is attached to Amazon Bedrock.